Structured outputs are available as a stable feature on Microsoft Foundry and on Claude Models on Google Cloud. The Google Cloud offering comes in two variants, Anthropic managed and Google managed, and the stable status covers both. On these platforms, a request to a supported model can include a JSON schema, and Claude's response follows it, so unstructured text such as an invoice becomes fields that code can read.